**Q: I'm new to this. If I tell Claude about my own function in a batch request, does Claude run it for me?**

Your code runs it. In the Claude API's Message Batches API, each request's `params` can include an optional `tools` array holding definitions of tools the model may use. For client tools, which are the ones you execute on your side, the model may respond with `tool_use` content blocks. Each such block represents the model's use of a tool and carries the input the model generated for it.

You then run the tool with that input. Afterward you can send the outcome back to the model in a `tool_result` content block, although returning results is optional. Note that including `tools` means the model may use them, which is not a guarantee that it will.